**Out of the box, will cleanup that my agent does under `/mnt/memory/` carry over to the real memory store? Self-hosted Claude Managed Agents, no sync options set.**

Yes, after a confirmation step. The delete-propagation option on `EnvironmentWorker` defaults to `"enabled"`, and in that mode a file is deleted from the store once a later sync confirms that it is still gone locally. The option is `memory_sync_deletions` in Python, `memorySyncDeletions` in TypeScript and `MemorySyncDeletions` in Go, where the zero value is `environments.MemorySyncDeletionsEnabled`.

Choose `"disabled"` if the worker should never delete anything from the store. Whichever value you pick, it governs deletions only: changed files are still uploaded and remote changes are still downloaded as usual.